Batch requests and cached prompts are billed differently from ordinary Claude API calls. A request sent through the Batch API costs half the base price. A prompt caching read costs a fraction of the base input price, and the fraction depends on the model: 10% on Claude Opus 5, 5% on Claude Opus 5.6, and 2.5% on Claude Fable 5.2. A developer who needs either kind of rate finds it in the full price list on the Claude Platform Pricing page, https://platform.claude.com/docs/en/about-claude/pricing.